# How to scaffold a new Claude Code plugin with `claude plugin init`

This procedure creates the skeleton of a Claude Code plugin. Run it from your shell, outside a Claude Code session, since `claude plugin` subcommands are the shell-side counterpart to the in-session `/plugin` panel.

1. **Pick a name.** The name does two jobs: it becomes the directory under `~/.claude/skills/` and the `name` in the plugin's manifest. The command has no flag for writing to a different location.

2. **Choose starter components.** The `--with` flag takes one or more of `skills`, `agents`, `hooks`, `mcp`, `lsp`, `output-style`, and `channel`, and scaffolds starter files for each.

3. **Run the command.** `new` is an alias for `init`, so either word works.

   ```bash
   claude plugin init my-helper --with skills hooks
   ```

4. **Add manifest details if you want them.** Include `--description <text>` in the command to fill in the manifest description. The author name comes from `git config user.name` and the email from `git config user.email` unless you pass `--author <name>` or `--author-email <email>`. If a `.claude-plugin/` directory already exists at the target, `-f` (`--force`) overwrites it.

5. **Read the output.** After validating the files it wrote, Claude Code prints `Created plugin "my-helper" at ~/.claude/skills/my-helper`. The id the plugin loads as follows, along with the `claude plugin disable` command that turns it off.

6. **Start a new session.** The plugin loads in your next session with an id of the form `<name>@skills-dir`, here `my-helper@skills-dir`. The exception is an organization whose administrator has blocked skills-directory plugins.